A concert promoter's booking assistant checks venue calendars on websites that offer no feed. It was prototyped in Python on the Claude API with Claude Mythos 5.1 and the SDK's browser toolset, the class that connects Claude to a browser driver. Production is planned for Claude Platform on AWS.

One thing needs changing before the move: the model. No Claude Mythos model is listed for the browser and computer use SDK toolsets on Claude Platform on AWS. There, the toolsets are in beta through the Messages API for Claude Fable 5.2, Claude Fable 5.1, Claude Fable 5, Claude Opus 5.6, Claude Opus 5.5, Claude Opus 5, Claude Opus 4.8, Claude Sonnet 5.6, Claude Sonnet 5.5, Claude Sonnet 5 and Claude Haiku 5.5.

The team chooses one of those eleven and retests. Amazon Bedrock is a separate platform with its own list, which does include Claude Mythos 5.1.